Three past exams is the threshold below which a professor's exam history counts as a thin sample, with weaker inferences about patterns. A student who supplies just one or two papers should be told plainly that the sample is that small, because a pattern drawn from a single exam is noise. These limits are set by exam-forecast, the skill in Anthropic's claude-for-legal law-student plugin that forecasts likely exam emphases from earlier exams.